**Q: Adding a reply tool to my Claude Code channel in TypeScript. What do I import, and where in the file does the handler code go?**

Import two schemas from the MCP SDK at the top of the file, with your other imports. Then register one `mcp.setRequestHandler(...)` handler for each, placed after the `Server` constructor and before `mcp.connect()`:

```ts
import { ListToolsRequestSchema, CallToolRequestSchema } from '@modelcontextprotocol/sdk/types.js'

// 1. const mcp = new Server(...)
// 2. mcp.setRequestHandler(ListToolsRequestSchema, ...)
// 3. mcp.setRequestHandler(CallToolRequestSchema, ...)
// 4. await mcp.connect(new StdioServerTransport())
```

The `ListToolsRequestSchema` handler describes the tools your server offers, and the `CallToolRequestSchema` handler runs when Claude invokes one. The constructor also needs `tools: {}` in its capabilities. Channels are MCP servers that push events into a Claude Code session, and they're in research preview.